**Two project areas that look alike**

Engineers on an airline-meal ordering system keep confusing "meals" with "meals2" in the Claude Console, since both names are vague and both carry the same color. One is production and the other is for testing. Someone proposes rebuilding both from scratch with clearer labels.

No rebuild is needed, because the name and color of a Claude Platform workspace (a separate area for a project, environment, or team) can be edited:

1. Pick the workspace from the list on the Workspaces page (`platform.claude.com/settings/workspaces`).
2. Open the three-dot **More actions** menu and choose **Edit details**.
3. Change the name, the color, or both, and save.

If either of the two were the organization's default workspace, renaming would be off the table. Every organization has one default workspace, and it cannot be renamed, archived, or deleted.